Flashing pre-made projects onto an M5Stack Cardputer is done by following on-screen prompts, and three things come before that. The project files have to be downloaded from the GitHub repo, the Cardputer has to be connected to a laptop through the USB-C cable, and Claude Code has to be opened and pointed to the downloaded folder, in that order. This sequence is the setup procedure for the Makers Station at Code w/ Claude 2026.